During shadow mode, outside the rollout percentage, or under **Allow with no check**, a file that's too large for screening isn't turned away by Anthropic on claude.ai. In the default case it is refused. Either way the organization's AI security server receives no file frame, the request it would normally rule on. The threshold behind this gap is the organization's size limit for Inference hooks file checks (in beta for Claude Enterprise).